Between 60% and 80% of each page should be covered, leaving minimal white space, in an equity research initiation report that follows Anthropic's template. A page combines two to four distinct elements drawn from tables, charts and blocks of text, with the charts placed inline among the paragraphs. The stated basis is that professional equity research is extremely information-dense. These targets come from the usage notes of `report-template.md`, part of the initiating-coverage skill in the anthropics/financial-services repository.